Storing `report.pdf` so that Claude can use it in later Messages API requests takes two imports, a client and one call. A read stream from `fs` is wrapped by `toFile`, whose second argument is `undefined` here and whose third declares the type `application/pdf`.

```typescript
import Anthropic, { toFile } from "@anthropic-ai/sdk";
import fs from "fs";

const client = new Anthropic();

const uploaded = await client.files.upload({
  file: await toFile(fs.createReadStream("report.pdf"), undefined, {
    type: "application/pdf",
  }),
});
```

The wrapped stream becomes the `file` parameter of `client.files.upload`, the Files API upload method in TypeScript SDK 0.119.0 and later.